**Where to start bringing history into Claude Desktop on 3P**

Bringing claude.ai history or earlier local sessions into Claude Desktop starts in the app's settings, assuming it is installed, runs in third-party (3P) mode, and has import enabled by an administrator, since the feature is off by default. On the **Settings > Import & export** page there is an **Import…** button. Clicking it launches the wizard named **Import from Claude**.